Owners (people with the Owner or Primary Owner role) handle the claude.ai side of correcting a Claude Enterprise MCP tunnel's domain or ID. An Owner opens the tunnel's page from **Organization settings > Tunnels**, reads the correct values there, provides connect tokens and setup tokens, and looks for or adds the certificate authority (CA). For research preview tunnels, the correction steps apply only on release 3.0.0 or later.